A script that lists a session's files the instant the session turns idle can come up short in Claude Managed Agents, which is in beta. Output files may reach the Files API list a few seconds later, so the remedy is a short delay followed by another list request. Presence in the list also serves as the completion signal: once a file is listed, its upload is complete. The files in question are the ones the agent wrote inside its sandbox to the output directory, `/mnt/session/outputs/`.